Changing the Model Context Protocol (MCP) specification, including its tool annotations, is done through the SEP process, the route for specification proposals. Discussion in a dedicated annotation group does not replace that route. Someone who wants a new annotation to become part of the specification therefore needs a SEP, because the output of the MCP Tool Annotations Interest Group is limited to non-binding recommendations.